Zero runtime dependencies and no build step mean that nothing separate has to be installed to run the experimental FHIR server in anthropics/healthcare. Node executes `src/index.mjs` as written, relying on node builtins alone. That server, mcp-server-fhir, is bundled in the `healthcare` plugin, whose `.mcp.json` locates it with the `${CLAUDE_PLUGIN_ROOT}` variable:

```jsonc
"args": ["${CLAUDE_PLUGIN_ROOT}/servers/fhir/src/index.mjs"]
```

Once the plugin is installed, the server is installed too.